**Q: Where does the data end for Sonnet 4.6 and Opus 4.6? Same date or different?**

Same date: August 2025. Claude Sonnet 4.6 and Claude Opus 4.6 were both trained on data up until that month. This is their knowledge cutoff, meaning the latest point their training data covers. Either model may not be aware of events or information that emerged after August 2025, and questions about more recent events may get inaccurate answers from them. To place that among nearby versions, Claude Haiku 4.5 has a slightly earlier cutoff of July 2025, and Claude Opus 4.7 has a later one of January 2026.